Claude Meetings, Anthropic's beta that brings Claude into video calls, treats outside guests differently by plan. On Team plans, Claude can join calls with outside guests by default, and an admin can turn this off. On Enterprise plans, until an admin allows it, Claude stays out of those calls and leaves if someone from outside joins partway through.